To check what his weather-log tool returns, Hiro has been sprinkling print statements through his Python MCP server and calling the function by hand with different arguments. He would prefer to type in some inputs and see the outcome.

The MCP Inspector, built into the Python MCP SDK, does that. Hiro activates his Python environment, runs `mcp dev mcp_server.py`, opens the local URL and connects to the server. When he selects a tool in the Tools section, the inspector shows a form for that tool's inputs; in version 1 the form appears in the right panel.

He fills in the form and runs the tool with "Execute Tool" in version 2, which `mcp dev` now starts, or "Run Tool" in version 1. The inspector executes the tool and displays the results, including the success status and any returned data.